**An MCP server error that doesn't produce an `ERROR` status**

In an OpenTelemetry trace from the Claude API, one kind of MCP client span (the span for a message the API sends to an MCP server) can keep an unset status although the server answered with an error. This happens when the API follows the request by connecting with `initialize` instead. The request in question is `server/discover`, and a filter for `ERROR` status won't match its span in that situation.